A wide multi-file investigation is the kind of job worth handing to a helper agent: large, genuinely independent and parallelizable. Work that takes only a handful of tool calls is not, and neither is verifying or double-checking the model's own output. Where a single helper can do the job, one is preferable to several, and the total launched should stay low. Because Claude Opus 5 delegates more readily than prior models, writing these rules into the prompt as a delegation instruction guides its use of subagents.